When input tokens are the main cost of a Claude API workload, a single worker making N passes in sequence, or a smaller number of lanes sharing a byte-identical prefix, converts prompt cache writes into cache reads. The layout these replace is N workers running at once, each with its own small variation on a common context, which yields N distinct entries that nobody shares. Prompt caching thus shapes how multi-agent systems are best arranged.